**Glossary: streaming terms in Claude's client-side refusal fallback (beta)**

These terms apply to streamed calls through the fallback middleware in the Python, TypeScript, C#, Go, Java, PHP, and Ruby SDKs. The Rust SDK and the `ant` CLI have no such middleware.

**Credit token.** A token that a refusal can carry and that the middleware sends with the retry. Every one of the seven SDKs retries a streamed refusal that has one. Where `betas` is an option, setting it to an empty list drops the default `fallback-credit-2026-07-01`, and refusals then have no token.

**Tokenless refusal.** A refusal without a credit token. Timing matters. Partway through the output, all seven SDKs return it to your code. Before any output, Python, Go, and PHP retry it, while TypeScript, C#, Java, and Ruby return it.

**Entry.** One item in your fallback list. On a streamed retry, Python, Go, and PHP apply all of its fields. The other four SDKs use only `model` and `speed`.

**Handover.** The point at which one model gives way to the next. A `fallback` block marks each one inside the open stream, which still has a single `message_start`. The final `message_delta` carries `usage.iterations`.

**Continuation.** The fallback model extending the partial output, which happens when the refusal permits it. An API rejection of that form leads to one more send of the retry without it.

**Skipped entry.** An entry whose fallback request failed. The credit token moves on to the next entry.

**Exhausted list.** The case in which every entry failed. Your code receives the refusal.